Before rolling out a crypto accounting add-on for Claude Code to her finance team, an engineer wants to know what is inside it and where each piece lives. For the TRES Finance plugin, the official TRES Finance plugin for Claude Code, the layout looks like this:

```
tres-finance-plugin/
├── .claude-plugin/
│   ├── plugin.json
│   └── marketplace.json
├── skills/
├── .mcp.json
├── CHANGELOG.md
├── LICENSE
└── README.md
```

The `skills/` folder bundles 20 skills, each in its own subfolder, such as `tres-tx-story` and `tres-cost-basis`. The `.mcp.json` file holds the TRES Finance MCP connector. Inside `.claude-plugin/`, `plugin.json` holds the plugin metadata and userConfig, while `marketplace.json` is the marketplace listing. To review the connector she opens `.mcp.json`, and to see the userConfig she opens `plugin.json`.